**I'm new to Claude Managed Agents and have written my own skill. Which call gets it onto the platform as a custom skill?**

Send `POST /v1/skills`, the Create Skill operation of the Claude Platform Skills API:

```
POST /v1/skills
```

The path has no ID in it, because it targets the skills collection. Once the skill exists, its Skills API ID (such as `"skill_abc123"`) is the value that fills `{id}` in paths like `/v1/skills/{id}`, and the value you give as `skill_id` when attaching it to an agent with `type` set to `"custom"`. To add a version to a skill that already exists, use `POST /v1/skills/{id}/versions`.